A workspace ID shows up in two places when curl lists rate limits on Claude Platform on AWS, and each place uses its own variable. The first is the URL path, where `$WORKSPACE_ID` fills the `workspace_id` path parameter of List Workspace Rate Limits in `/v1/organizations/workspaces/$WORKSPACE_ID/rate_limits`. The second is a request header whose value is `$ANTHROPIC_AWS_WORKSPACE_ID`. That header is named `anthropic-workspace-id`, and it is sent together with the SigV4-signed AWS credentials.